The prompt cache in the Claude API, which holds content that repeated requests can read back, has a default lifetime of 5 minutes. Each time the cached content is used, that 5-minute window refreshes, and the refresh costs nothing extra. Applications that need a longer window can opt into a 1-hour cache duration, which carries an additional cost.